An older, tagged release of a Claude Code plugin can end up excluding the users it was meant to serve. One cause is a supported-version range written in the marketplace entry, the catalog item that lists the plugin: an earlier release with no range of its own takes on the entry's range. To let users on Claude Code v2.1.323 or later receive the earlier release, declare the range in each release's `plugin.json` where needed and keep the entry free of `engines`.